**I've written a few MCP servers and am adding the Skills extension. Once I declare it, which methods am I on the hook for? Could I skip `skills/get` if my list is thorough?**

You can't skip it. A Model Context Protocol (MCP) server that declares the `io.modelcontextprotocol/skills` extension MUST implement both `skills/list` and `skills/get`. The first lets clients discover available skills, and the second retrieves a skill entry by its URI. The skill files, meaning `SKILL.md` and any supporting files, are served through `resources/read`.

The order matters on the client side as well. Clients issue `skills/list` and `skills/get` only after they observe the server's declaration, which the server makes in `server/discover` together with the `resources` capability.